**Which setting governs projects outside Cowork?**

Members' use of projects outside Cowork depends on the admin setting labeled "Chat", the one that decides whether they can chat with Claude at all. The Claude Compliance API exposes it as the true/false setting `chat_enabled` in the response of Get effective organization settings. Whether Chat and Cowork are unified is a separate question: admins see it as "Chat and Cowork unified", and the API names it `chat_cowork_unified_enabled`. Limits that come from a member's role are not reflected in either value.